The single-agent-loop-kit's Baseline step asks that the shared eval grade the outcome and not the path. Outcome means what changed in the systems and what the user was told. Path means which agent or tool ran. The step gives a practical reason for the rule: checks on the path break the moment the design changes, and changing the design is what the kit is for.